`group_id` and `group_name` show the level at which a plugin's installation preference was changed. They belong to the `plugin_installation_preference_updated` activity, which `GET /v1/compliance/activities` in Anthropic's Compliance API returns when an org admin makes such a change. For a group-level override, `group_id` is the tagged group ID and `group_name` is the name of the group. For an org-level change, `group_id` is null.